**Claude voice mode update, July 23, 2026**

Claude's voice mode, the feature for talking with Claude by speech, received a beta update that Anthropic announced on July 23, 2026. The update brought three changes. Voice mode now runs on Claude Opus and Claude Sonnet as well as Claude Haiku. It can reach the tools a user has connected, such as Gmail and Slack. It also speaks many more languages than it did before.